**`error.details.error_code` in Get Bundle Target**

`error.details.error_code` is the location in the response body where the Claude API reports a specific error code for Get Bundle Target, the beta Claude Tag endpoint that fetches one Bundle's attachment to a Slack channel or workspace. A code such as `api_key_scope_missing`, which accompanies HTTP status 403, is the value of this field.